Rangers using a wildlife-monitoring assistant want early sightings quickly, not after all 6,000 camera-trap images are classified. In one session, Claude's response to the "classification started" notice was empty, the app discarded it, and then a lynx turned up in the first batch.

The app relies on async tools in the Claude Messages API. Its last `user` message still carries the call's first `tool_result` with `status: "running"`. That block isn't the place for output, and one message can't hold two results for a call. The default is to hold the sighting for the final result. To get it to Claude sooner, the app sends the same request again, adds Claude's response to `messages`, and then delivers the sighting as a late result, meaning a further `tool_result` for the same call:

```json
{ "type": "tool_result", "tool_use_id": "toolu_04", "status": "running", "content": "Batch 1 of 12: lynx at camera 8" }
```